**Q: Throughput graph just dropped to zero. Service is down, right?**

Not necessarily. The checklist for the `incident-investigate` skill, in Anthropic's claude-tag-oncall plugin, warns that a throughput or success metric falling to zero has two possible meanings: the service stopped, or the agent or exporter that sends the metric stopped reporting. It calls this "data gap vs real drop". To tell them apart, check a second signal for the same service that is collected independently, such as the load balancer's request count, a downstream consumer's intake, or host-level CPU. If that second signal is flat-normal, suspect the metrics pipeline, not the service.